**I have a box of old family pictures scanned in black and white. Is there something for Claude that can add color to them?**

Colorize Photos, a plugin listed in the Claude marketplace, is made for this kind of job. Its listing says it brings black and white photos from your MegaScenes library back to color, so the pictures it works on are the ones held in that library. The subjects it names are family photos, old portraits, weddings and places. According to the listing, the colorized version keeps the same composition and the same people as the original, so a wedding portrait should come back with the same framing and the same people in it, now in color.